**Code review: a Linear integration for a self-hosted Claude Managed Agents sandbox (TypeScript)**

The pull request puts a Linear API key in the agent's system prompt as a fallback, and adds this handler to the orchestrator (the process consuming the session's SSE stream):

```ts
if (event.type === 'agent.custom_tool_use' && event.name === 'linear_graphql') {
  const result = await linear.request(event.input.query, event.input.vars)
}
```

**Blocking: key in the system prompt.** Remove it, and don't move it into a user message either. Prompts and messages are saved in the session's event history, `events.list()` returns them, and compaction summaries include them. The key would be persisted and API-readable for the session's whole life.

**Approved: choosing a custom tool.** Vault `environment_variable` credentials aren't yet supported on self-hosted sandboxes, so a host-side call is the right pattern. It would also be right for a client that rejects the vault's placeholder on a local format check, a secret that has to stay inside your infrastructure, or a call needing host-side binaries.

**Blocking: no permission check.** Each `agent.custom_tool_use` carries `evaluated_permission`. This branch should run only for `'allow'`; `'ask'` and `'deny'` need their own handling.

**Blocking: the result is never returned.** Send `user.custom_tool_result`, linked by `custom_tool_use_id`.

```ts
if (event.type === 'agent.custom_tool_use' && event.name === 'linear_graphql' && event.evaluated_permission === 'allow') {
  const result = await linear.request(event.input.query, event.input.vars) // host's key
  await client.beta.sessions.events.send(session.id, {
    events: [{
      type: 'user.custom_tool_result',
      custom_tool_use_id: event.id,
      content: [{ type: 'text', text: JSON.stringify(result) }],
    }],
  })
}
```